An integration engineer is filling in a request template in his HTTP client so that teammates can look up a tunnel's secret. He wants to know which header fields to offer and which one nobody may skip.

For the Claude API's Tunnels API, the Reveal Tunnel Token endpoint (`POST /v1/tunnels/{tunnel_id}/reveal_token`) lists three headers:

- `anthropic-version`, an optional string
- `anthropic-beta`, an optional array of AnthropicBeta values
- `anthropic-workspace-id`, an optional string

The `anthropic-beta` entry deserves care. It is typed as optional, but the Tunnels API is in research preview and requires `anthropic-beta: mcp-tunnels-2026-06-22`, so his template should always fill it in. The API may change without a deprecation period, and the connector token that the call returns is a credential.